**Consent versus completion in MCP URL mode**

A user can agree to open an external URL without yet having finished what the page asks for, and a Model Context Protocol (MCP) client receives no direct word of how that out-of-band interaction ended. What the client can report is the agreement itself. In URL mode elicitation under specification version 2026-07-28, it does so with the result `{"action": "accept"}`, which a server must read as consent, not as proof that the interaction is complete.